A platform engineer, Wen, deploys one TypeScript service into several Google Cloud projects and is tired of editing a hard-coded project name before every release.

In `@anthropic-ai/google-cloud-sdk`, the TypeScript SDK for Claude Models on Google Cloud (Anthropic managed), the `AnthropicGoogleCloud` client takes the GCP project id through its `project` option and uses it to derive the base URL. The same value can come from the environment variable `ANTHROPIC_GOOGLE_CLOUD_PROJECT`, so Wen can set it per deployment and drop it from the code.

Wen can also leave both unset. If there is no `project` option, no environment variable and no `baseURL`, the client resolves the project lazily from the Google credentials, at or before the first request:

```ts
const client = new AnthropicGoogleCloud({
  workspaceId: 'wrkspc_...',
});
```